`backgroundTasks()` in the TypeScript Agent SDK (v0.2.139 or later) moves running Bash commands and subagents to the background without ending them. Each tool call it affects returns to Claude immediately with a result saying that the task is running in the background, and the turn carries on. When the task later finishes, Claude Code emits an `SDKTaskNotificationMessage`, which is how the completion is reported.